A campaign that spends for 14+ days with zero results, or whose cost per result is more than 40% worse than the account's trailing 90-day average, is rated Problem. Any one of three conditions gives the rating Watch: cost per result 15-40% worse, frequency (views per average person) above 3, or volume down two weeks running. A rating of Working requires steady or rising volume along with a cost per result within 15% of the average or better. These statuses are defined in the diagnostics reference of the ad-manager skill in Anthropic's Small Business plugin.